**Drafting a newsletter with Claude takes me so many messages**

Hi all! I usually start with "write me a newsletter," then explain who reads it, then remember three things it has to mention, and suddenly I'm way into my limit. What should I do differently?

**Answer:** Brief Claude fully before it drafts. For writing assistance in the Claude apps, lay out three things comprehensively: your requirements, your target audience and the key points to cover. For your newsletter, that means saying what the piece has to do, who reads it and every item it must mention. A thorough outline leaves less to clarify later, so you need fewer follow-ups and use your plan's message allocation more efficiently.